An agent loop that takes only the first `tool_use` block and looks up `input.action` needs rework before it can drive computer use on Claude Opus 5.6. One turn can hold multiple actions, so the loop iterates over every block. For each block, it finds the action in `name` and echoes `toolset_name` on the corresponding result (`ToolsetName` in Go and C#, `toolsetName` in PHP and Java). These requirements come with the toolset `computer_toolset_20260801`.